**Entries vanish from a Bundle when a GitHub organization disconnects**

Once a GitHub organization is disconnected, its repositories drop out of a Claude Tag Bundle's lists, yet the access can work and be listed again if the connection returns. A repository that the GitHub App stopped reaching behaves likewise if it comes back. Two other grants stay hidden and can include write access: those to a personal account's repositories, and those through a GitHub Enterprise host that's set up twice or uses a port other than 443. All four are absent from Get Bundle Repositories in the Claude Tag API (beta, Claude Enterprise organizations only).